**No pattern, no diff: what it means**

An absent `pattern` combined with an empty diff is a recognized case in preserved thinking on the Claude API. A `thinking` block was dropped, or a 400 came back, on a pair of requests in which nothing sent differs: the diff shows no change and the digests match. This is not a bug in the harness, meaning the client code that builds the requests. Report the request id to Anthropic.